A review packet has to be built for the right people, so Claude Cowork needs the roster, reporting lines and review-cycle dates, and the Gusto connector supplies them. Keeping work from slipping between self-review and calibration calls for the cycle's tasks and deadlines, which the optional Asana connector reads. Google Drive is a third suggested connection. Each tool needs its own connector, with permissions and access staying under the user's control.